Tokens carrying `workspace:developer`, one of the Workload Identity Federation scopes on Claude Platform, match what a workspace API key in the same workspace can do. The scope is set as the federation rule's `oauth_scope` and spans all non-administrative Claude API endpoints in the rule's workspace:

- Messages, including streaming and token counting
- Models
- Managed Agents and their sessions
- Files
- Skills